List Plugin Shares is an endpoint of the Claude API's Plugins API, which is available to Claude Enterprise organizations only. Its route is:

```
GET /v1/organizations/plugins/{plugin_id}/shares
```

For a member-owned Plugin, it returns the shares that the Plugin's owner has given. A share can target every member of the organization, an RBAC Group, or one member. Results are ordered with the most recently granted share first. Organization-owned Plugins have no shares, and the endpoint returns 404 for them.